**Q: How do I remove a native Claude Code install on Windows, PATH entry included?**

Delete the executable and the version files in Windows PowerShell:

```powershell
Remove-Item -Path "$env:USERPROFILE\.local\bin\claude.exe" -Force
Remove-Item -Path "$env:USERPROFILE\.local\share\claude" -Recurse -Force
```

The `PATH` entry that the Claude Code installer added is removed separately. Open **System Properties > Environment Variables**, edit your user `Path` variable, and delete any entry that ends in `.local\share\claude\bin`.

These steps apply to the native installation. A copy installed with WinGet or npm has its own uninstall command, and if `claude` still runs after the cleanup, a second installation or a leftover shell alias from an older installer is the likely reason.